`inference_data_privacy.human_review` is a Workspace's human review setting in the `BetaWorkspace` object of the Claude API's beta Create Workspace endpoint. Its `type` is either `"disabled"` or `"enabled"`. A `disabled` value is not sufficient alone: Anthropic's human review is off only while the setting is `disabled` and Anthropic's approval stands. The field is returned when `efs-2026-10-01` is in the `anthropic-beta` header and the feature is enabled.

```json
{ "human_review": { "type": "disabled" } }
```